A food truck operator rings up hundreds of small orders through Square each week, yet his bank shows only a handful of lump deposits. He wants to know which records correspond to those lumps.

Square calls these settlements Payouts, and each covers 1–2 business days of sales, according to the settlements reference in the month-end-prep skill of Anthropic's Small Business plugin. The reference names four key fields from the Square Payouts API:

- `id`, the payout ID
- `arrived_at`, the date the funds landed in the bank account
- `amount_money.amount`, the net payout in cents, with Square's fees already removed
- `status`, where only `PAID` is used for reconciliation

Each bank lump should be compared with one payout rather than with individual orders. The operator keeps the payouts in `PAID` status, reads the amount as cents, and uses `arrived_at` as the date to compare.